Kenji manages developer laptops that update on different schedules. His chart of auto mode blocks by reason shows that some machines label far fewer blocks than others, although all of them set `OTEL_LOG_TOOL_DETAILS=1`.

The Claude Code version may explain the gap. The label is the `classifier_category` attribute on the `claude_code.tool_decision` OpenTelemetry event, which names the policy or built-in rule the auto mode classifier cited when blocking a call. It requires v2.1.301 or later, and earlier releases omitted it in more cases:

- Before v2.1.302, it was absent on any block that server-side classifier review decided.
- Before v2.1.323, it was absent on blocks that named a policy.

Kenji should compare versions across the fleet before reading the difference as real. Even on v2.1.323 or later, the attribute appears only when `classifier_verdict` is `"block"` and the classifier gave exactly one recognized name.